To keep a long equipment catalog ready for reuse, the developer of a camera rental counter app set up a scheduled job that sends Claude a dummy question over and over. Real customers walk in every twenty to forty minutes.

A longer time to live (TTL) for the prompt cache suits that rhythm better. In the Anthropic PHP SDK, the cache marker is the `cacheControl` key with the value `['type' => 'ephemeral']`. Adding `'ttl' => '1h'` to that value sets the cache's time to live to one hour.

```php
$message = $client->messages->create(
    model: 'claude-opus-5-6',
    maxTokens: 16000,
    system: [
        ['type' => 'text', 'text' => $catalog, 'cacheControl' => ['type' => 'ephemeral', 'ttl' => '1h']],
    ],
    messages: [['role' => 'user', 'content' => 'Which lenses fit this camera body?']],
);
```

The type stays `ephemeral` for the one-hour version. Reading `$message->usage->cacheReadInputTokens` on these Claude Opus 5.6 responses verifies the hits.